**MCP sign-in tokens and plugin uninstall**

MCP sign-in tokens, from signing in to a service through a Claude Code plugin's MCP servers, are not revoked by `claude plugin uninstall`. They can remain on your computer after the plugin is gone. If the service you signed in to lists connected apps, remove Claude Code from that list. When your distrust extends to the owner of the marketplace, the catalog the plugin came from, remove the marketplace as well.